A single string can carry both a readable sentence and machine-readable chart points if a blank line separates them. On the server, the tool builds that string:

```typescript
text: `Revenue is up ${data.change}% over the ${range}. Chart rendered.\n\n` +
      JSON.stringify(data.points),
```

The widget reverses the packing in its `app.ontoolresult` handler before drawing on `<canvas id="chart">`:

```js
const text = content[0].text;
const jsonStart = text.indexOf("\n\n") + 2;
const points = JSON.parse(text.slice(jsonStart));
```

Adding 2 moves the index past both newline characters. This arrangement comes from the display-only chart template in the `build-mcp-app` skill of the mcp-server-dev plugin in anthropics/claude-plugins-official.